# Decision guide: which Claude for Microsoft 365 options apply to your organization

Anthropic's December 16, 2026 post, "Advancing Claude for Microsoft 365", ties different options for the Claude add-ins to different conditions. Four questions sort them out.

**Are you on a paid plan?**
If so, Claude for Outlook is available to you. The post announced its general availability on all paid plans, where it joined Claude for Excel, PowerPoint and Word. Redesigned redlining in Word and better deck building in PowerPoint were announced alongside it.

**Are you on an Enterprise plan?**
Anthropic lists a set of controls for security teams on Claude Enterprise plans:

- For looking over add-in sessions, there is the Compliance API.
- For sending add-in activity elsewhere, a stream can go to your own OpenTelemetry collector.
- For encryption of add-in data, customer-managed keys can be used.

**Do you use Microsoft Purview?**
Among the Enterprise controls is one that depends on this Microsoft product. An organization that uses Purview can select the sensitivity labels that are off limits.

**Do you run Claude through a cloud platform or a gateway?**
The Enterprise Admin Console, in beta as of the announcement, can manage the add-ins for customers who reach Claude by any of four routes:

1. Amazon Bedrock
2. Google Cloud Vertex AI
3. Microsoft Foundry
4. The customer's own gateway

As an example, a company that runs Claude through Microsoft Foundry falls under the last question and can manage its add-ins from the Enterprise Admin Console.